**Setting a timeout on a non-streaming curl call to Claude**

A timeout for the curl command is part of each non-streaming sample request (`"stream": false`) to the Messages API's beta Create a Message endpoint on cloud platforms. URLs and credentials vary among Microsoft Foundry, Claude Platform on AWS, Google Cloud (Anthropic managed) and Google Cloud (Google managed), yet the timeout value is 600 on all four. The curl option that sets it is written `--max-time 600`.